Three teams at a hotel chain want Claude to draft replies to guest reviews: the web team writes TypeScript, the front-desk software is C#, and the booking engine is Go. Billing runs through the company's AWS account, so all of them use Claude Platform on AWS. Each team asks what to install and which name to look for.

The Anthropic SDK offers a platform-specific client in each language:

| Language | Install command | Client |
| --- | --- | --- |
| TypeScript | `npm install @anthropic-ai/aws-sdk` | `AnthropicAws` |
| C# | `dotnet add package Anthropic.Aws` | `AnthropicAwsClient` |
| Go | `go get github.com/anthropics/anthropic-sdk-go/v2/aws` | `anthropicaws.NewClient()` |

Whichever one a team picks, it handles AWS SigV4 request signing, the region-based base URL, and the `anthropic-workspace-id` header. The client is in beta in all three languages.